At a company that builds warehouse-robot software, engineers use Claude every day through a Claude Enterprise organization. One of them falls for a phishing email and gives away his sign-in. The platform lead wants a stolen login to be of little use outside company networks.

A Claude Enterprise organization has its own IP allowlist for this purpose. The beta feature grants access to the apps that it covers, such as Claude in a browser and the desktop and mobile apps, only from specific IP ranges. An attacker who has a user's sign-in but connects from elsewhere finds it much harder to use.

Owners and primary owners can set up the list, on the **Organization and access** page under **Organization settings** in claude.ai. It applies to the entire organization, and owners are subject to it too.